Copying a colleague's settings, a developer at a museum audio-guide company kept the short server names `exhibits` and `tickets` but deleted a line about a base domain that looked optional. Now she is unsure whether those short names can still be matched.

They cannot. In the MCP tunnel proxy configuration (MCP tunnels on Claude Platform, research preview), `tunnel_domain` holds the base domain assigned to the tunnel. When it is set, route lookup strips that suffix from the incoming hostname, which lets `routes` keys be bare subdomains. The field is required whenever the keys are bare subdomains. When it is empty, each key must be an exact full hostname.

She can either restore the line or spell out every hostname in full. Restoring it looks like this, with a placeholder domain:

```yaml
tunnel_domain: tunnel.example.com
routes:
  exhibits: http://10.1.0.4:8080
  tickets: http://10.1.0.5:8080
```